**Start from the number you want to report**

"How often does the migrated app beat the old one?" asks for a win rate. "How good is the answer to case 12?" asks for an absolute score. In an eval of a Claude app, the first kind of question is comparative and needs a baseline, so it goes to pairwise comparison, where a judge picks the better of two outputs. The second kind goes to a pointwise rubric, where a judge scores one output alone. Pointwise grading also covers the situation in which no baseline is available.